The old objection to letting an agent reason through a workflow, with no predefined logic holding it in place, was that models weren't smart enough to make the approach reliable. “But the models are smart enough now,” said Andrew Lee, a co-founder of Firebase. Lee is CEO of Tasklet, and his team chose on purpose to design the product around model reasoning rather than fixed workflow rules.